Which requests is the agent stuck on? A wedding-planning service keeps its own spreadsheet-like tally of vendor lookups sent and answered, and the tally drifts out of step with reality.

Claude Managed Agents (beta) reports the outstanding calls itself. When a tool call is still waiting and the session has nothing else to do, it emits `session.status_idle` with `stop_reason.type` equal to `requires_action`. The field `stop_reason.event_ids` then lists the calls that still wait on the app. This Python loop prints them:

```python
with client.beta.sessions.events.stream(session.id) as stream:
    for event in stream:
        if event.type == "session.status_idle":
            if event.stop_reason.type == "requires_action":
                for event_id in event.stop_reason.event_ids:
                    print("waiting on", event_id)
```

One caution applies to sessions with async tools, where the agent keeps working while a call waits. There the idle event can come much later or never, and its list can be incomplete.